`Cross-matter context:` is a flag in the practice-level CLAUDE.md, the practice profile of the privacy-legal plugin in Anthropic's claude-for-legal repository. Its default value is `off`. The plugin's matter-workspace skill specifies that while the flag is off, a skill working in matter A **never reads** files in `matters/B/` for any other `B`. The skill describes this rule as "the confidentiality guarantee the setting exists to provide."